"My check has passed every day for a month. Does it detect anything?" asks the author of a chess-coaching app on `claude-opus-5-6`. The check is supposed to notice when the app alters earlier turns and invalidates Claude's stored reasoning.

With preserved thinking on the Claude API, a thinking block fails the prefix check when something before it changes. A test for that deserves trust only after it has been seen failing. Through the app's own code, run a session that makes Claude think, then change something deliberately, such as adding a `system` prompt on the third request only.

For this step, send the beta header `anthropic-beta: thinking-binding-controls-2026-08-01` and this setting:

```json
{
  "thinking": {
    "type": "adaptive",
    "block_binding": {
      "prefix_mismatch_behavior": "drop_block"
    }
  }
}
```

`"drop_block"` suits this step because the response lists every invalid block in its `input_transformations` array instead of stopping at the first.